**When the demo uses the wrong key**

A developer edits the key in the repo-root `.env` of Anthropic's anthropics/commerce-agents repository, yet the retail demo keeps using an old one. He wants to know which value counts.

The examples take chat credentials from `ANTHROPIC_API_KEY` or `ANTHROPIC_AUTH_TOKEN`, read in `demo_common/host.py`. The environment wins over `<vertical>/.env`, which wins over the repo-root `.env`. A key exported in his shell, or left in `retail/.env`, overrides his edit. When the variables are unset, the client credential chain is used.

To rely on that chain regardless, he can set `COMMERCE_DEMO_AUTH=sdk`, which skips the `.env` files and clears the key variables. The `--federated` flag sets it for him:

```bash
python scripts/run_demo.py retail --federated
```

The API reads its variables at startup, so any change needs a restart.